An event coordinator asks Claude to suggest a theme for a company retreat. The answer is tidy, but she wants alternatives weighed before a theme is chosen. Her workaround is to open several chats and compare the answers herself.

Process steps handle this inside a single prompt. A process step is a specific instruction about what Claude should do along the way, rather than a description of the finished text. Giving Claude such steps makes it think through different options and considerations before it generates the final response. She could write:

```
Suggest a theme for our company retreat.

Steps:
1. Brainstorm 3 possible themes
2. Consider how each suits a team of 40 people
3. Pick the strongest theme
4. Outline a one-day schedule around it
```

The comparison she was doing manually is now part of what Claude is told to do.